When Claude prompts a user to sign in to WeInc, a person without an account can make one then, at no cost. Having that WeInc account is a requirement for turning a link or screenshot into a website of one's own with the Copy Any Design plugin.